# Decision guide: will the egress gateway work for your service in self-hosted Claude Managed Agents?

An environment variable credential keeps a secret out of the sandbox. The agent's commands see a placeholder, and the egress gateway (`cma-egress`) substitutes the real value in outgoing requests. Three questions help decide whether a given service fits.

**Who runs the server?** If you run the Claude Managed Agents server yourself and turn on its egress gateway, these credentials are accepted. The hosted guides call them unsupported with self-hosted sandboxes, but that remark applies to the hosted service and not to a server of your own.

**How does the service take its secret?**

- *In the `Authorization` header:* this works by default, and it is the only header that does.
- *In another header:* this works once you allow the header. List it together with `Authorization` in `egress.swap_header_names`. For the Compose stack, use `CMA_EGRESS__SWAP_HEADER_NAMES` in `.env`.
- *In the URL or the request body:* this doesn't work, because the gateway never puts a value in either place.

The credential must declare header injection explicitly. Set `injection_location` to `{"header": true}` in JSON, since a self-hosted server refuses a credential without it. Java and PHP call the field `injectionLocation`, and C# and Go call it `InjectionLocation`.

**Which program makes the request?** With the gateway on, it is the sandboxes' only path to the internet, and they find it through `HTTPS_PROXY` and related variables. A program has to honor those variables. Maven and Gradle are examples of Java tools that don't read them, and such tools reach nothing at all.